**Why a response you received may not be continuable**

Getting a reply from the Claude API doesn't guarantee that a message thread (beta header `message-threads-2026-08-12`) can continue from its `id`. Some replies are delivered without being stored, for instance when `max_tokens` truncates a final tool call. Continuing also fails if the reply came from a fallback model, hasn't finished generating, or includes a `compaction` block. The same happens when your new messages carry a `compaction` block that has a summary, or once the thread has expired. Each case returns a 404 with the code `thread_not_found`.